**Profile, organization, workspace: the scope of each EFS rule**

The rules around Enterprise Frontier Safeguards (EFS), a beta feature available on Claude Platform on AWS, attach at different levels. Knowing the level tells you how far a decision travels.

The widest level is the Verification Portal profile (https://portal.anthropic.com). Accepting the EFS terms turns on the Compliance API, which records activity, for the accepting organization and for every other eligible organization linked to the same profile. Organizations linked after acceptance can receive it as well. The profile is distinct from the parent-organization hierarchy. When a Claude Console organization has a parent, the Compliance API passes neither to the parent nor to the other organizations beneath it.

Next comes the organization. EFS is meant for an organization's internal use, and offering it to customers requires Anthropic's approval of the company. A company that offers EFS is subject to different rules for Access Transparency, the record of Anthropic personnel access to the data it covers. These rules govern only the organization carrying customer traffic. Program compatibility is also checked across organizations. Some Anthropic access programs can't be combined with EFS, so tell your Anthropic account team or Anthropic support which ones your organizations use. The Cyber Verification Program is compatible.

The narrowest level is the workspace, and Anthropic Human Review shows how the levels interact. The ability to turn it off comes from accepting the terms and belongs to an Organization Admin. On Claude Platform or Claude Models on Google Cloud (Anthropic managed), turning it off for one workspace enables Access Transparency for that workspace, and this can't be undone. On Claude Platform on AWS, the per-workspace triggers are turning on EFS and attaching a customer-managed key.